A genealogy site holds boxes' worth of transcribed family letters and wants a short Claude summary of each one. Members will see the summaries whenever they appear, yet the Java importer calls Claude letter by letter, waits on every reply and pays the standard rate.

The Message Batches API suits this job. It accepts Messages API requests at `POST /v1/messages/batches` and works through them asynchronously, meaning the program submits the set and collects the answers later. The charge is 50% of standard prices. In the Java SDK the submission is `client.messages().batches().create(...)`.

The trade is time. Most batches complete within 1 hour, but the maximum is 24 hours. The site should therefore tell members that summaries can take up to a day, even though they will usually be ready much sooner.